A solo developer making a research-notes assistant sees Claude Mythos marked Active among the Claude API's models and plans to make it her default, although her organization has never been through any verification with Anthropic. Active status does not mean open access here. Claude Mythos 5.2, Claude Mythos 5.1 and Claude Mythos 5 are all Active but available to verified organizations only.

The current Claude Fable, Opus, Sonnet and Haiku models are not marked with that restriction, so she should choose from those families. Claude Fable 5.2, with the model alias `claude-fable-5-2`, is the closest fit: Claude Mythos 5.2 is the same model as Claude Fable 5.2, with the same capabilities and limits, and Claude Fable 5.2 is open to all customers. Using `claude-mythos-5-2` requires verification through one of Anthropic's verification programs, such as the Cyber Verification Program.